**Auto-compact and unrecognized model IDs in Claude Code**

When Claude Code doesn't recognize a session's model ID, it works from an assumed context window. Sessions like this used to be able to grow beyond that window. Version 2.1.223 (August 6, 2026) made auto-compact hold them inside it. Anyone who wants the previous handling back can set `CLAUDE_CODE_DISABLE_UNKNOWN_MODEL_WINDOW_ENFORCEMENT=1`.